Outdated answers inside a Claude project can come from outdated files. Every conversation in a project, which is a self-contained workspace in the Claude apps, automatically has access to the documents uploaded there, so old material can carry into new responses. The recommended habit is a periodic review and update of those documents, which together are called the project's knowledge base, or project knowledge.